A warehouse agent was streaming a reply when the connection broke, just after Claude asked to look up two stock levels. The developer needs to know whether to run those lookups.

His agent uses the SDK thread helper for message threads (beta, Claude API), which holds the conversation on the server between requests. After a dropped stream, the helper keeps the finished blocks and any text received. When that kept part ends in tool calls, he answers them in his next message.

The rule changes if the request uses a strict tool or a JSON output format. Then he must not run the calls or continue the thread. He starts a new thread with a create request that omits the response and ends with his own last message. If the helper's params (`thread.params` in Python) end with that `assistant` message, he removes it from `messages` first.